**Q: New to MCP Apps here. When should my app take over the whole screen in Claude instead of staying a small card in the chat?**

Choose full screen mode when the interaction is complex enough to need an immersive interface. MCP Apps are interactive interfaces shown within a Claude conversation, and an inline card is meant to stay compact. Full screen is the fit for:

- Dashboards and data visualizations
- Tools for detailed analysis
- Editing a document
- Content the user should give focused attention to
- Rich tasks that need more room than an inline placement gives

A short status update or confirmation belongs in an inline card, while a dashboard the user wants to study belongs in full screen.